`applyFlagSettings()` in the TypeScript Agent SDK (streaming input mode only) writes its values to the flag-settings layer, the precedence tier also called programmatic options. The values are merged over whatever the inline `settings` option of `query()` set at startup. `effortLevel` is an exception to this layering: the level you pass replaces a level that came from `--effort` or from settings, and that includes managed settings.